Under Enterprise Frontier Safeguards (EFS), Anthropic's beta Zero Data Retention offering for eligible organizations, Anthropic Human Review is always off. No one at Anthropic reviews an EFS workspace's data through that process. Screening still takes place: automated safety monitoring, a set of systems that look for misuse patterns across many requests, checks the traffic, and no person sees your content during that check. The findings are reviewed by people at your own organization.